`RateLimitedQueue` is a JavaScript class that the Zoom plugin's rate-limits reference (in Anthropic's knowledge-work-plugins repository) offers for high-volume Zoom API applications. Its constructor defaults to `maxConcurrent = 10` and `minDelayMs = 100`. No more than `maxConcurrent` requests run together, and each finished request is followed by a `minDelayMs` wait before another is taken.

```javascript
class RateLimitedQueue {
  constructor(maxConcurrent = 10, minDelayMs = 100) {
    this.queue = [];
    this.running = 0;
    this.maxConcurrent = maxConcurrent;
    this.minDelayMs = minDelayMs;
  }
  
  async add(requestFn) {
    return new Promise((resolve, reject) => {
      this.queue.push({ requestFn, resolve, reject });
      this.process();
    });
  }
  
  async process() {
    if (this.running >= this.maxConcurrent || this.queue.length === 0) {
      return;
    }
    
    const { requestFn, resolve, reject } = this.queue.shift();
    this.running++;
    
    try {
      const result = await requestFn();
      resolve(result);
    } catch (error) {
      reject(error);
    } finally {
      this.running--;
      await sleep(this.minDelayMs);
      this.process();
    }
  }
}
```